**Checking the generated page in an agent-run hillclimb**

*An agent session proposes the changes in my Claude API eval hillclimb and also produces a results page beyond `report.html`. What should I tell it about building and verifying that page?*

Tell it to build the page with a script. That session proposes changes, so it must not see held-out (test-split) content, and it reads no transcripts itself. A script assembles the page without the session going through those files. Verification is where leaks happen: the session opens the finished page to check it, and at that moment it reads everything the script embedded. The script alone therefore protects nothing. It has to keep held-out content out of the page and write links to those files.